`created_by` is a top-level field in the example response of Get Agent (Amazon Bedrock), the beta Claude API endpoint that retrieves a Managed Agents agent. It identifies who created the agent. In the example the creator is an AWS IAM role, described by an `arn`, a `role_id` and the type `role_actor`:

```json
"created_by": {
  "arn": "arn:aws:iam::111122223333:role/ExampleRole",
  "role_id": "AROAEXAMPLEID",
  "type": "role_actor"
}
```